**Q: Of the models that work with the SDK's browser and desktop toolsets, which one would tie us to the fewest platforms?**

Claude Mythos 5.2 is the most restricted. For the beta browser and computer use SDK toolsets, the Python and TypeScript classes that connect Claude to a browser or desktop over the Messages API, it's listed in four places: the Claude API, Claude Models on Google Cloud (Anthropic managed), Claude Models on Google Cloud (Google managed) and Microsoft Foundry (hosted on Anthropic). Amazon Bedrock, Claude Platform on AWS and Microsoft Foundry (hosted on Azure) all omit it. By comparison, Claude Mythos 5.1 and Claude Mythos 5 also appear on Amazon Bedrock.